**Enforcing the built-in Bash sandbox through managed settings**

The built-in Bash sandbox is the only sandboxing approach that Claude Code itself enforces across an organization. It restricts Bash, PowerShell, and Monitor tool commands, and it does not support native Windows. Administrators deliver the `sandbox` settings keys through managed settings in one of two ways: as a file managed by the organization's MDM (device management), or from claude.ai as server-managed settings. The example sandbox policy is the place to start.